**Q: Which tool search options are there, and what do I put for `type` and `name`?**

The Claude beta Messages API provides two tool search variants, BM25 and regex. Each has one fixed `name` and accepts either a dated or an undated `type`.

For BM25, `name` is `"tool_search_tool_bm25"`, and `type` may be `"tool_search_tool_bm25_20251119"` or `"tool_search_tool_bm25"`. For regex, `name` is `"tool_search_tool_regex"`, and `type` may be `"tool_search_tool_regex_20251119"` or `"tool_search_tool_regex"`.

```json
{"type": "tool_search_tool_bm25_20251119", "name": "tool_search_tool_bm25"}
```

```json
{"type": "tool_search_tool_regex_20251119", "name": "tool_search_tool_regex"}
```

The date suffix belongs only in `type`; `name` stays undated and is how the tool appears in the model's `tool_use` blocks.